**Claude Tag and the earlier Claude in Slack: memory and proactive work**

Claude Tag, the second generation of the Claude app in Slack, has per-channel memory plus workspace notes shared from public channels. It also does proactive work through routines and channel watching; a routine is a scheduled or run-once task Claude runs on its own. The earlier Claude in Slack (Legacy), now retired, had no memory and did no proactive work.